Two years into building a wedding-venue management assistant on the Claude API, a developer has written functions for catering orders, seating charts, florist bookings, invoices, parking and guest transport. A typical question, such as "Move the Okafor party to table six," needs only one of them. Her workaround is a hand-written keyword router that guesses which functions to attach to each request, and it breaks whenever staff phrase something in a new way.

The tool search tool on Claude Platform addresses this case. It lets Claude discover tools and load them on demand, so Claude can find the seating function when the request calls for it.

The name is easy to confuse with the web search tool, which does a different job. Web search looks on the web and cites results, while tool search finds and loads tools for Claude to use.